**Q: Can Claude help get revenue recognition data out of signed customer contracts before anything is booked?**

Yes. Claude Academy describes a finance use case for this called contract to ledger extraction, which runs in Claude Cowork. Claude reads executed contracts, pulls out the fields needed for ASC 606 (the revenue recognition standard), and fills them into a revenue recognition (rev-rec) intake sheet. It also flags exceptions, meaning contracts that don't fit a standard pattern, so an accountant can look at them before they reach the general ledger (GL). The output is two things: a populated intake sheet and a list of contracts that need human review ahead of booking.